**Q: When I update a Claude Tag Slack channel through the Claude API, I assume I have to resend every setting or the missing ones get wiped. Right?**

No, omitting a setting is safe. The beta Update Slack Channel endpoint (`POST /v1/organizations/claude_tag/slack_channels/{id}`) does a partial update, and it treats "absent" and "null" differently:

- **Left out of `settings`:** the setting stays exactly as it was.
- **Sent as `null`:** the channel's stored value is cleared, and the channel then inherits that setting.

Send only what you want to change. To stop a channel from holding its own value and return it to the inherited one, send an explicit `null`. Check that your JSON serializer doesn't emit `null` for untouched fields, because that would clear them.